**Must the old token always be put back after a failed switch?**

Not always. When a Claude Enterprise MCP tunnel's connect token switch fails on Docker Compose, restoring depends on how fast the cause can be fixed. If it can't be corrected immediately, take the old token from your secrets manager, where it stays until revoked, and write it to `data/connect-token` with this command:

```bash
(
  sudo -v && printf 'Connect token: ' && read -rs TOKEN; echo
  [ -n "$TOKEN" ] && printf %s "$TOKEN" |
    sudo install -m 0400 -o 65532 -g 65532 /dev/stdin data/connect-token &&
    sudo ls -l data/connect-token
)
```

It is the same command as in **Store the new token**.